**Q: Doesn't stepping down a Claude tier double as a sanity check? If my narrow eval pass was a fluke, I figure the next probe will reveal it.**

It won't. In the model × effort cost walk, a pass sends you down to the next tier, and a fail there tells you nothing about whether the pass above was real. The smaller tier can miss the quality floor in both cases: when the larger tier truly clears it and when the larger tier just drew a lucky run. So stepping down can't expose a false pass. The safeguard has to come earlier. If the passing cell's margin over the floor is inside the noise bar (run-to-run variation on your eval), run it a second time before promoting it to incumbent.